The session ID that identifies a `/workspace` volume on Docker Compose isn't what identifies it on Kubernetes. In a Kubernetes deployment of self-hosted Claude Managed Agents, the volume takes its name from the sandbox, so an operator who wants to mount a session's files read-only needs the sandbox name. Docker Compose uses `<project>-ws-<session-id>`, whereas the Kubernetes volume is called `workspace-<sandbox-name>`.